Before a Claude Enterprise organization can run hosted security scans, an admin has to switch the feature on at claude.ai/admin-settings/claude-code. The people running scans need premium seats, Extra Usage must be on with a spend limit, Claude Code on the Web must be enabled, and the target repositories, hosted in the cloud on github.com, need the Anthropic GitHub App installed. These are the prerequisites that Anthropic's AI-native SDLC playbook gave on August 21, 2026, for Claude Security, then in public beta.